**The cost of a hard kill on a self-hosted memory worker**

Two things go wrong when a self-hosted Claude Managed Agents worker dies by hard kill in the middle of a session with memory stores. Unsynced edits are gone, and a stale directory such as `/mnt/memory/user-preferences/` remains until it is removed, which must happen before another session attaches that store. Both follow from the fact that a killed worker runs no teardown at all. To avoid them, map SIGTERM to cancellation, use that signal for stopping, and give the SDK's `EnvironmentWorker` at least 30 s before forcing it down.